Knowing where a customer stands with Anthropic's Enterprise Frontier Safeguards (EFS) means answering three questions. Has approval been rejected? Is a feature that the platform depends on `inactive`? Might something have just changed? A status value in `programs.efs.status` answers the first, the features answer the second, and the **Program status updated** webhook event (Claude Platform only) signals the third, though it misses some changes. Status values, features, and the change event make up the status fields and events for EFS platforms.